`forceLoginOrgUUID` and `forceLoginMethod` (set to `"claudeai"` or `"console"`) are Claude Code login keys normally taken from a machine's MDM policy or managed settings file. If that policy or file omits either key, the value in remote settings applies instead. Until every client runs v2.1.299 or later, set the keys in server-managed settings from claude.ai as well.

```json
{
  "forceLoginMethod": "claudeai"
}
```